A design agency is moving offices, and its network addresses will change over the weekend. Marisol, the IT administrator, wants a Python script that first shows which addresses the agency's Claude Platform organization currently has on its approved list and then submits the new ones.

The IP allowlist resource in the Anthropic Python SDK's beta namespace fits, since it has one method for reading and one for writing:

```python
before = client.beta.organization.ip_allowlist.retrieve()
after = client.beta.organization.ip_allowlist.update(**params)
```

Here `client` is the SDK client and `params` carries the change. The read, `retrieve()`, needs no arguments and issues GET /v1/organizations/ip_allowlist. The write, `update(**params)`, goes to the identical path as a POST request. Both hand back a `BetaIPAllowlist`, which lets Marisol print `before` and `after` side by side.